Taylor McCaslin is identified in Anthropic's customer story on GitLab as Group Manager of Product, Data Science AI/ML at GitLab, the DevSecOps company that uses Claude for AI features. McCaslin stated the company's mission in these words: "Our mission is to enable everyone to contribute to and co-create the software that powers our world." McCaslin added, "That's a major undertaking we do not take lightly."